**Q: Same type of complaint from Claude on PR after PR. I've replied to it several times. Is there a lasting fix?**

Yes: ask a maintainer to add a rule to the repository's `REVIEW.md` file. That is the remedy when Code Review, the managed service where Claude reviews GitHub pull requests, keeps coming back with the same kind of finding.

Replies serve a narrower purpose. The next review of a pull request reads the replies on its earlier findings, and it can resolve a thread or post one follow-up reply. For a pattern that recurs, tell a maintainer which kind of finding keeps appearing and request a `REVIEW.md` rule that covers it.